**All of our egress has to pass through an HTTP proxy that re-signs TLS. Does that rule out a Claude Enterprise MCP tunnel?**

It doesn't. Two parts of the tunnel stack can reach Anthropic through your network's HTTP forward proxy: the setup component and the tunnel client. That holds for a proxy that simply passes TLS along and for one that intercepts it, although interception brings extra decisions about what the proxy may inspect.

Keep the names straight when you talk to your network team. The forward proxy belongs to your network and carries outbound connections. The stack also ships its own proxy, called `mcp-proxy`, and that component is separate from the forward proxy.